**One code path for mixed farm paperwork**

Members of a farming cooperative send in seed catalogues, soil notes and machinery manuals for Claude to answer questions about. Some items are PDF uploads, some are links to PDFs, and some are typed text. The C# developer had started writing a separate converter to flatten each kind into a string.

Document input in the Claude C# SDK covers the variety with a single block type. A `DocumentBlockParam` has a `Source` of type `DocumentBlockParamSource`, a union that holds exactly one of:

- `Base64PdfSource`
- `UrlPdfSource`
- `PlainTextSource`
- `ContentBlockSource`
- `FileDocumentSource`

The developer picks the source class matching each item and keeps the block around it unchanged. For an uploaded PDF encoded as base64:

```csharp
new DocumentBlockParam { Source = new Base64PdfSource { Data = base64String } }
```